Suppose a developer wants kept thinking to remain valid after an API-written summary while running Claude Sonnet 5.6, Claude Opus 5.6, or Claude Fable 5.2, and is choosing between two AWS options. Amazon Bedrock lists none of those models for the compaction with preserved thinking beta. The option that supports all three through the Messages API is Claude Platform on AWS.